**List Message Batches**

List Message Batches is a Claude API endpoint, covered in the beta API reference, that is called as `GET /v1/messages/batches`. It returns all of the Message Batches that exist within a Workspace. Results come back in reverse order of creation, so the batch created most recently sits at the top of the list and older batches follow it.